**Q: Strange thing: files from my agent's tools, plus a `skills` folder, appeared in the directory where I launched `ant beta:worker poll`. How do I send them elsewhere?**

That's the default. The `ant` CLI worker for self-hosted Claude Managed Agents (beta) downloads skills into its working directory, and tools read and write files there too. The `--workdir` flag chooses that directory, and without the flag it's `.`, the current directory.

Create the directory first, since it must exist before the worker starts:

```bash
mkdir -p "$HOME/agent-files"
ant beta:worker poll --workdir "$HOME/agent-files"
```

Anthropic's cloud sandboxes keep skills in `/workspace`. When your working directory is a different one, update the agent's system prompt so Claude can locate the skill files.